A coding bootcamp instructor is asked by a student what programmers will work in once agents write much of the code. He wants one executive's stated view to discuss in class. Rodrigue Schäfer, Vice President of Platform at Delivery Hero, gave his in a Claude customer case study. He said that by embedding agentic engineering into software delivery through Herogen, Delivery Hero's autonomous software delivery agent, "we have moved the primary interface to the change request itself." His reasoning is that natural language replaces rigid programming syntax, which lets engineers "lead with intent rather than code" and focus on high-level innovation and complex problem-solving. Schäfer also named the aim: "It's about achieving quality as high as possible and going toward zero interactions with developers." The instructor should present zero interactions as a direction Schäfer described, not a finished result.